Dana freelances as a mobile developer and runs Claude Code on an API key. After she installed an add-on that approves actions, a command her screening script normally rejects ran anyway, and some confirmations stopped appearing.

The add-on is a mod that handles the `tool.check` event, answering after `PreToolUse` hooks such as her script. Her setup has no managed settings, no `managed-mcp.json` file, and no Team or Enterprise `/login` as the session's credential. Any of those would load Claude Code's built-in guard by default.

Lacking all three, the mod can approve a call that a `PreToolUse` hook blocked, and some calls that a deny rule refuses. A call it approves can skip the prompt from an ask rule, a `PreToolUse` hook, or `permissions.blockReadsOutsideWorkingDirectories`. It can also skip a `--permission-prompt-tool` or `canUseTool` callback. Dana has to decide whether she trusts the mod with that reach.